Shopify is treated by the content-strategy skill in Anthropic's Small Business plugin as the best place to get anything its sales brief says about specific products. The skill pulls revenue and units sold for each SKU, meaning each individually tracked product. Those per-SKU figures show which products are top performers and which are slow movers. The skill's reference file, "More sources," calls that split "the spine of the brief."